A large customer had churned in week three of the quarter, and Oluwaseun's plan for the next six months no longer made sense. Several items depended on each other, and leadership wanted a reordered plan tied to company objectives.

Typing `/roadmap-update` in Anthropic's Product Management plugin is the way to start that job. The command creates a product roadmap, updates an existing one, or reprioritizes it, and reprioritizing is what Oluwaseun needed. It supports three formats: Now/Next/Later, quarterly themes, and OKR-aligned roadmaps. Because leadership asked for a link to objectives, the OKR-aligned format fits her case. The command also supports dependency mapping, which bears directly on her linked items. The plugin is primarily designed for Cowork, Anthropic's agentic desktop application, and works in Claude Code as well.